Hiroshi is building a nightly inventory job for a research lab. To fetch the second batch of environments from the Claude API, he plans to count upward through page numbers: 1, 2, 3.

The beta List Environments endpoint, `GET /v1/environments`, pages with a cursor instead. Its optional `page` query parameter takes an opaque cursor, a string that the caller passes back without interpreting. The string comes from the `next_page` field of the previous response. If one response ends with `"next_page": "page_MjAyNS0wNS0xNFQwMDowMDowMFo="`, the following request is:

```bash
curl "https://api.anthropic.com/v1/environments?page=page_MjAyNS0wNS0xNFQwMDowMDowMFo=" \
    -H 'anthropic-version: 2026-10-21' \
    -H 'anthropic-beta: managed-agents-2026-04-01' \
    -H "Authorization: Bearer $ANTHROPIC_API_KEY"
```

His job should repeat this step with each new token and stop once `next_page` is `null`, which signals that no results remain.